**Claude Opus 5 on Amazon Bedrock rejects an effort message**

A request that changes effort with a `system` message works for Claude Opus 5 on the Claude API but fails with a 400 on Amazon Bedrock, where the text is `Extra inputs are not permitted`. Bedrock gives that same text for models that don't support per-message effort (beta) at all, Claude Fable 5 among them. Outside Amazon Bedrock, such models produce a more explicit 400 message: `output_config.effort requires a model that supports per-turn effort; this model does not`.